**Q: Our runbook says the Claude apps gateway's over-budget error names the period, like "daily". The errors we get now show only a reset date. Which is right?**

Both, for different gateway server versions. Before v2.1.319, the message named the period and reset time:

```text
spend limit reached (daily; resets 2026-08-08 00:00 UTC)
```

Before v2.1.225, it was only `spend limit reached`, with no period, reset time, or `retry-after` header.

From v2.1.319, the message gives the UTC reset date for a cap above `"0"`. This example also has the text of `admin.blocked_message` appended:

```text
spend limit reached · resets Dec 1 · request an increase at https://go.example.com/claude-limits
```

Your runbook describes the older format.